A graduate student studying how an automated trial forecast is built asks how unresolved issues get recorded, and what exactly the summarizing agent hands back when it finishes.

The answer is in the integrator prompt of the Clinical Trial Forecast skill, in Anthropic's anthropics/life-sciences repository. The agent it directs maintains the synthesis, a cited summary, for one report section. It must keep a final section called "Open questions", and those questions must be specific. The prompt closes by defining what to return:

```
Return `synthesis_markdown` and `open_questions` (list of strings).
```

There are two outputs. `synthesis_markdown` carries the rewritten synthesis, and `open_questions` is a list of strings. The student will therefore find open questions in two places: as the final section that a reader sees in the synthesis, and as a separate returned list.